**Q: Where's the ZDR status on a user profile? All I can find is an EFS one.**

That's the field you want. For a platform's end customers on Claude Platform, zero data retention (ZDR) relies on the very same eligibility mark as Enterprise Frontier Safeguards (EFS), so a ZDR customer's status is reported in `programs.efs.status`. In the C# and Go SDKs it's `Programs.Efs.Status`.

Sharing a mark doesn't make the two offerings interchangeable. ZDR comes with terms of its own and runs in a workspace of its own. You set those up, and mark an eligible customer, through the ZDR steps for checking which end customers are eligible. If your customers apply to Anthropic directly, the steps for letting end customers apply for ZDR are used instead.